Expect to reject most items on a list of Claude API cost levers, since each one helps only certain workload shapes. In the example that Anthropic's cookbook works through, the strongest contenders on cost each lost a correct answer, while code execution, tool search, context editing and compaction found no numeric work, only small schemas and only short loops. Knowing where the money goes before choosing levers is the job of the cost profile.